# Annotated shell session: no output twice from a new MCP tunnel client

This walkthrough follows a Docker Compose host for a Claude Enterprise MCP tunnel, midway through moving to a new connect token, the credential that the tunnel client reads at startup. The new token is already in `data/connect-token`, and every command runs in the deployment directory.

The operator starts a second tunnel client beside the first:

```bash
OLD=$(docker compose ps -aq tunnel-client)
docker compose up -d --no-deps --no-recreate --scale tunnel-client=2 tunnel-client
NEW=$(docker compose ps -aq tunnel-client | grep -v "$OLD")
```

Next comes the command that removes the old client only if the new one has authenticated:

```bash
sleep 5; docker logs "${NEW:?}" 2>&1 | grep "at capacity" ||
  { docker logs "$NEW" 2>&1 | grep "relay authenticated" && docker stop "$OLD" && docker rm "$OLD"; }
```

It prints nothing. A second run also prints nothing, which means recovery begins.

*Note 1: keep this terminal open.* Recovery belongs in the shell that ran the switch, since `$NEW` was assigned the second client's container ID there.

*Note 2: look first, then remove.*

```bash
docker logs "$NEW"
docker rm -f "$NEW"
```

*Note 3: traffic is still served.* The original client keeps working, but a restart would make it read the stored token, and the file now holds the new one.

*Note 4: restore only if the fix has to wait.* This operator can't correct the cause immediately, so they rerun the **Store the new token** command and enter the old token from their secrets manager:

```bash
(
  sudo -v && printf 'Connect token: ' && read -rs TOKEN; echo
  [ -n "$TOKEN" ] && printf %s "$TOKEN" |
    sudo install -m 0400 -o 65532 -g 65532 /dev/stdin data/connect-token &&
    sudo ls -l data/connect-token
)
```

An immediate fix would have made this restore unnecessary.